**I assumed the restock skill in the Small Business plugin only works if I'm on QuickBooks. Is that so?**

No. QuickBooks is not what the `restock` skill in Anthropic's Small Business plugin runs on. The skill works from Shopify, from Square, or from an uploaded CSV of sales and stock. QuickBooks is one of the connectors that deepen it, along with Gmail or M365, Calendar, and NetSuite. An owner who has only a sales and stock export can still use `restock` to work out a reorder, and those extra connections add depth when they are available.